**Why restoring old reasoning breaks newer reasoning**

Consider a harness that strips a thinking block from a Claude Sonnet 5.5 conversation, continues for several turns, and later reloads the original block from storage. The thinking written during those intervening turns becomes invalid once the block reappears. To keep it valid, the harness leaves out for good any block it has removed. The rule comes from preserved thinking, the Claude API check that compares replayed thinking with the history it came from, and it holds on all models that have that check.